The Savri Claude Connector limits what Claude can reach in the Savri web analytics platform, according to Savri's listing in the Claude marketplace. Claude accesses only the sites that the user already has access to in Savri. The listing also says that the read scope and the write scope, the permissions for reading and for making changes, are granted separately at consent time.